**Freeing the native object in a C++/CLI wrapper**

Releasing the native object held by a managed wrapper happens in one place in the basic pattern of the Zoom plugin's Video SDK Windows UI guide, part of Anthropic's knowledge-work-plugins repository. That code checks the raw pointer `m_pNative`, runs `delete m_pNative;` when it is set, and assigns `nullptr`. It is the finalizer, `!ManagedWrapper()`, which acts as the fallback. Disposal through `IDisposable.Dispose` reaches the same code by running `this->!ManagedWrapper();` and then `m_disposed = true;`, which is the body of the destructor, `~ManagedWrapper()`. The header declares the pair like this:

```cpp
~ManagedWrapper();       // Destructor (IDisposable.Dispose)
!ManagedWrapper();       // Finalizer (destructor fallback)
```